**We have External Storage attached, but `safeguards_storage` reads `none`. Which one wins? And can transcripts use `none` too?**

The `none` value is the one that counts. In a Workspace's `inference_data_privacy.safeguards_storage`, the field that says where data retained by Anthropic's safeguards systems goes, a `type` of `none` means that your organization's zero data retention applies. That holds even if External Storage is still attached. A recent change to the field may not have taken effect yet.

Transcripts can't use it: `none` is for `safeguards_storage` only and doesn't apply to `transcripts_storage`. To see either field in the Claude API's `BetaWorkspace` object, include `efs-2026-10-01` in the `anthropic-beta` header, since `inference_data_privacy` is returned only with that beta value.